If a Python application breaks after a minor upgrade of the `anthropic` package, check whether it relied on something that the SDK never documented or intended for outside callers. The Anthropic Python SDK allows backward-incompatible changes to those parts in minor versions, even when the parts happen to be public. That rule is one of the listed exceptions to its general use of Semantic Versioning (SemVer), and it concerns library internals.